**Who configures the proxy after managed settings are removed**

Suppose a company's managed settings used to give Claude Code a network proxy or an extra certificate, and the company now administers Claude Code from the Enterprise Admin Console. The console has no way to carry those values over, so the job passes to the developers. Administrators should look for such values before they remove the managed settings, then ask developers to define `HTTPS_PROXY` for the proxy or `NODE_EXTRA_CA_CERTS` for the certificate. A shell environment works, and so does the developer's own Claude Code settings file.